**Leftover cloud settings that would pick up the bill**

Aisha watches cloud spending at an online retailer. Reviewing the image that runs the company's Claude Code cloud sessions, she notices Amazon Bedrock entries in its managed settings file, added long ago for an experiment. She doesn't want session usage charged to that cloud account.

The image is for runners in a Claude Code self-hosted environment, which is in public beta on Team and Enterprise plans. Before those runners move to Claude Code v2.1.345 or later, Amazon Bedrock or Google Cloud settings should be deleted from the runner image's managed settings file, unless the company wants sessions to bill its cloud account. A team that does want that billing leaves the settings in place. Aisha asks the platform team to remove the entries as part of the update preparation, ahead of updating the fleet beyond the first test runner.